An expanded list of 3-5 options comes back when the user names a specific type of Claude Code automation, as in the prompt "what MCP servers should I use?" Otherwise the analysis of the codebase yields the top 1-2 highest-value recommendations per category. Both list sizes describe the behavior of Claude Code Setup, a plugin in the claude.com marketplace that suggests automations tailored to a project.